**Why a refreshed Claude Code marketplace doesn't match the default branch**

If a refreshed plugin marketplace in Claude Code lacks commits that exist on its repository's default branch, check whether it was added pinned to a branch or tag. Such a marketplace follows that ref: each refresh brings it to the ref's newest commit and ignores the default branch. The `ref` field in the JSON marketplace listing shows the pin for `github` and `git` sources. This tracking behavior belongs to `claude plugin marketplace update`.

```bash
claude plugin marketplace list --json
claude plugin marketplace update your-marketplace
```